The nda-review component of Claude's Commercial Legal plugin is a reference for fast triage of inbound NDAs (non-disclosure agreements). It sorts them into GREEN, YELLOW or RED so that the team spends lawyer time only on the ones that need it. The listing says it is built for sales and BD (business development) staff to self-serve before they contact legal.